An old assistant and a current one sit side by side in a surf-forecast app. The developer wants to add a one-line summary to each, but she hesitates, worried that sending only that line will blank out the instructions and tools she set up months ago.

Both assistants are agents in Claude Managed Agents (beta), where an agent is a reusable, versioned configuration of model, system prompt and tools. Updating one is a partial operation. A request containing only `description` changes only `description`, and every field she leaves out keeps its stored value. Because the configuration has changed, the platform generates a new version of the agent.

The old assistant is a different matter if it was archived earlier. The API rejects every update to an archived agent, so her new summary can be applied only to the agent that isn't archived.